Adding a tipping option to a food delivery app touches the checkout screen in one GitHub project and the payment endpoint in another. The developer has been running the job twice, once per project, and copying notes between the runs.

A single Claude Managed Agents session can mount both. Its `resources` array takes one `github_repository` hash per repository, and here each hash has its own mount path and its own `authorization_token` field. In the Ruby SDK, under `client.beta`:

```ruby
resources = [
  {
    type: "github_repository",
    url: "https://github.com/org/frontend",
    mount_path: "/workspace/frontend",
    authorization_token: "ghp_your_github_token"
  },
  {
    type: "github_repository",
    url: "https://github.com/org/backend",
    mount_path: "/workspace/backend",
    authorization_token: "ghp_your_github_token"
  }
]

session = client.beta.sessions.create(
  agent: agent.id,
  environment_id: environment.id,
  async_tools: {type: "enabled"},
  resources: resources
)
```

The frontend is mounted at `/workspace/frontend` and the backend at `/workspace/backend`. The token is written in both hashes, even though the value is the same.